**Questions and Answers on Ramp's Reported Results with Claude Code**

All results below come from Anthropic's customer story on Ramp, a financial operations platform whose engineers adopted the AI coding assistant Claude Code.

**How much AI-suggested code did Ramp ship into its codebase?**
The story reports 1+ million lines of AI-suggested code implemented in 30 days.

**What share of Ramp's engineers used Claude Code?**
The headline figure is 50% weekly active usage across engineering. The body text is slightly more cautious and says that nearly 50% used it weekly, with many engineers using it daily. Anthropic's story read this as a high retention rate, showing that engineers were increasingly adopting the tool and benefiting from it.

**Did incident handling get 80% faster?**
The claim is narrower than that. Ramp was connecting Claude Code to its observability stack through Model Context Protocol (MCP) servers, and early observations suggested that this could cut initial incident triage time by up to 80%. The gain would come from on-call engineers grasping complex system issues quickly, without assembling data from multiple sources by hand.

**Is there a number for the throughput gain from parallel work?**
No figure accompanies that claim. Ramp's developers run several Claude Code sessions simultaneously on one codebase, each assigned a different task, and the story states that this eliminates wait time and significantly increases throughput.

**Which results are stated as achieved and which are preliminary?**
The code volume and weekly usage are reported as achieved. The triage reduction is described in detail as an early, potential effect of tooling that was still being built.